A change of role, or a departure from the organization, doesn't disable the credential that the person created for signing out Claude Enterprise members. An incident script built on the beta Admin API endpoint `POST /v1/organizations/users/{user_id}/sign_out` can go on using it afterward. An organization that wants the access stopped has to delete it. The credential in question is an Enterprise Admin API key with the `write:members` scope.